**Q: I'm new to the Claude Code Migration Kit and filling in the gap inventory prompt. It has two bracketed blanks, and I honestly don't know what goes in either. Help?**

The two placeholders in `prompts/02-gap-inventory.md` are `[name your gap]` and `[reviewer model]`. For `[name your gap]`, write the thing your target language demands that the source language let developers keep in their heads. The kit's examples are ownership and lifetimes (when moving to Rust), interface contracts, nullability (when moving to TypeScript strict) and error propagation. For `[reviewer model]`, use the model named in the Model plan that was signed off at the feasibility gate. That model runs the skeptic reviewers, which attack the inventory's entries.